**Q: I pasted a big block of XML into the SAML settings for Claude for Government. How can I tell it's really pointing at our agency's provider and not at something else I copied by mistake?**

Look at the single sign-on card on the Identity and access page. After SAML becomes active, Claude for Government displays two values there that it extracted from the metadata you pasted into the **IdP metadata XML** field: the Entity ID and the SSO URL. As tenant administrator, compare them with what you expect from your identity provider. They are shown so that you can confirm the connection points to the right place.